# Questions and answers about briefings in Cowork

**How does Cowork get at my information?**
Cowork is a workspace in Claude with two routes to your data. Connectors link it to your tools, and Claude in Chrome lets it read browser tabs. After you add messaging, task and dashboard sources, it queries them in parallel.

**Why use it for a daily briefing?**
Because Claude is connected to messaging, task tools and dashboards simultaneously, it can read whole conversation histories, bring up discussions you never joined, and link a metric to the threads behind it.

**Will Claude start working right after my first prompt?**
It may ask questions first. Typical ones concern the channels that matter most to you, the timeframe to cover, and the format of the briefing. Claude then builds a plan, shown in the sidebar for your review. This helps it work more independently and hand back something nearer to finished.

**Can I see what it is doing while it runs?**
Yes. The progress panel displays, in real time, the connectors being queried. When a briefing runs longer than you expected, the panel shows which platform is holding it up.

**Can it collect everything about a single topic?**
It can. Ask Claude to pull together all mentions of a project, a person or an issue across your sources. For headcount planning, you might tell it to draw on Slack, Notion and anything on the dashboard related to hiring or team size.